A school-bus routing tool tries to be tidy: whenever a helper checking a route looks finished, it archives that helper's thread. The logs fill with HTTP 400 responses.

These threads belong to a dynamic workflow run in Claude Managed Agents (beta), and a client can't archive a run's thread while the run is open. The refusal carries `error.details.error_code: "workflow_run_open"`. The exception is a thread the server has already archived, which explains why some calls didn't return this error.

The step can be removed, because the server archives every run thread itself, no later than the end of the run. If the tool still archives other threads, it can skip run threads by their `workflow_run_id`, which is `null` everywhere else:

```python
# Python; threads is a list of parsed JSON objects
candidates = [t for t in threads if t["workflow_run_id"] is None]
```